`current-audio-change`, `host-ask-unmute-audio`, `active-speaker` and `auto-play-audio-failed` make up the Audio category in the Zoom plugin's event reference table for the Zoom Video SDK for Web. `current-audio-change` fires when the local audio state changes, and `host-ask-unmute-audio` fires when the host requests an unmute. `active-speaker` marks a change of active speaker, while `auto-play-audio-failed` means that the browser blocked autoplay.

```javascript
client.on('current-audio-change', (payload) => {
  console.log('Audio:', payload.action, payload.type);
});
```